Keeping both an agent's tool execution environment and the services it reaches inside an enterprise's established boundaries is, by Anthropic's account, the joint result of two Claude Managed Agents features announced at Code w/ Claude London 2026. One gives the customer control of the sandbox where tools run, and the other links agents to private Model Context Protocol (MCP) servers. Anthropic named them self-hosted sandboxes (public beta) and MCP tunnels (research preview).